One question settles the choice between the two routes to Claude through AWS: does the project need Bedrock's own ecosystem, or does it need Anthropic's API at full parity with IAM and billing handled natively in AWS? The first answer leads to Amazon Bedrock, which AWS runs. The second leads to Claude Platform on AWS, which Anthropic runs. Both are available side by side.